An accounts payable specialist at a fund administrator gets three messages before lunch. A partner asks what was paid to one law firm last quarter. A vendor asks why its invoice hasn't moved. An associate asks which funds shared the cost of an audit bill.

All three match questions that Ceviche MCP lets a user put to Claude. Ceviche MCP gives Claude read-only access to books kept in Ceviche, a finance operations platform for venture funds and fund administrators. Its listing says users can ask about:

- spend by vendor, entity, project, month or quarter
- which bills are waiting on approval, and who they're waiting on
- how a bill was allocated across funds

She can ask Claude for that quarter's spend with the law firm, then whom the stalled invoice is waiting on, then how the audit bill was split.